Questions to a beekeeping advice app range from "when do I add a super?" to tangled accounts of a failing colony. Its developer is about to hardcode one number of tokens that Claude may spend reasoning before each answer. On current models the Claude API recommends a different setup for extended thinking: adaptive thinking, which takes no token figure. It is the mode to use on Fable / Mythos 5/5.1/5.2, Opus 4.6+ and Sonnet 4.6+, in place of a fixed `budget_tokens` value. In the TypeScript SDK:

```typescript
const response = await client.messages.create({
  model: "claude-opus-5-6",
  max_tokens: 16000,
  thinking: { type: "adaptive" },
  messages: [{ role: "user", content: "Why is my hive losing bees in June?" }],
});
```

The fixed budget is deprecated on Opus 4.6 and Sonnet 4.6. On Fable / Mythos 5/5.1/5.2, Opus 4.7+ and Sonnet 5+ it is removed and returns a 400.